**`path` across the four text editor commands**

`path` is a parameter of every command in Claude's text editor tool (`str_replace_based_edit_tool`, type `text_editor_20250728`, used through the Messages API), but what it points to depends on the command:

| Command | What `path` identifies |
|---|---|
| `view` | the file or directory to view |
| `str_replace` | the file to modify |
| `insert` | the file to modify |
| `create` | where the new file should be created |

Of the four, `view` is the command whose `path` can be a directory, as in `src/`.